# Decision Guide: Which Claude Code Extension Fits the Need?

Claude Code can be extended in several ways, and each answers a different question. Work through the questions below to pick one.

**Must the action happen every time?** Choose a hook. Hooks are shell commands you write yourself, and Claude Code executes them at fixed points in its lifecycle. Because Claude Code triggers them, the action is guaranteed to run and is not left to the LLM's choice. Needs that fit this pattern include:

- reformatting files once Claude has edited them
- checking or stopping a command before it runs
- alerting you when Claude is waiting for input
- adding context at the start of a session

More generally, a hook is the tool for enforcing project rules, removing repetitive work, and integrating Claude Code with existing tooling.

**Does the check call for judgment?** Some conditions cannot be expressed as a deterministic rule. For those, Claude Code offers prompt-based hooks and agent-based hooks, both of which have a Claude model evaluate the condition.

**Does Claude need more instructions or commands to work with?** Use a skill, which gives Claude additional instructions and executable commands.

**Should the work run apart from the main context?** Use a subagent, which runs a task in an isolated context.

**Do you want to reuse the extension elsewhere?** Use a plugin, which packages extensions so they can be shared across projects.

| Need | Feature |
| :- | :- |
| An action that always runs | Hook (shell command) |
| A condition assessed by a Claude model | Prompt-based or agent-based hook |
| Extra instructions and commands | Skill |
| Isolated task context | Subagent |
| Sharing across projects | Plugin |